**Q: I came across something called Clear Street Studio in the Claude marketplace. What does it actually do?**

Clear Street Studio is a connector that links Claude to your Clear Street accounts. Once it is connected, you can ask Claude about your portfolio and your account activity in plain language instead of pulling reports. Its Claude marketplace listing names holdings, positions, orders, trades and P&L (profit and loss) among the things you can query, and adds "and more." In practice, you type a question such as "What are my largest positions across all accounts today?" and Claude answers from your Clear Street data.